**Briefing: How the ic-memo Skill Treats Risk**

*Subject.* The `ic-memo` skill belongs to the `valuation-reviewer` agent plugin in Anthropic's `anthropics/financial-services` GitHub repository. It turns deal terms, financial analysis and due diligence findings into a structured memo for a private equity investment committee (IC) deciding whether to approve a deal.

*Stance.* The skill calls for memos that are factual and balanced, with the bull case (for the deal) and the bear case (against it) both presented honestly. Its instruction on downside is direct: "Don't minimize risks. IC members will find them anyway; credibility matters".

*Where risk appears.* Risk shows up near both ends of the memo. The 1-page Executive Summary names the top 3 risks and their mitigants, alongside the company description, deal rationale, key terms, recommendation and headline returns. Later, Section VIII, Risk Factors, also 1 page, ranks the key risks by severity and likelihood, attaches mitigants to each, and identifies deal-breaker risks if any exist.

*The call.* Section IX, Recommendation, comes directly after Risk Factors. It states one of three clear outcomes, Proceed, Pass or Conditional proceed, and lists key conditions or next steps.

*Status of the output.* According to the repository's README, what these agents produce is draft analyst work for review by a qualified professional. Every output is staged for human sign-off, and none of it constitutes investment advice.